How frequently the watched thing changes is the guide for setting the interval of a recurring Claude Code job. Delba de Oliveira and Michael Segner present this as a way to manage token usage, under the heading "Don't run routines more often than you need to." A routine is a cloud-hosted loop made with `/schedule`. The tip appears in their June 30, 2026 article, "Loop engineering: Getting started with loops."